**Q: I'm new to Claude Code, and it sometimes starts editing before it has really understood what I asked, so I end up redoing things. Can I fix that once instead of nagging it every time?**

Anthropic's November 25, 2025 guide to CLAUDE.md files addresses this problem. CLAUDE.md is a configuration file whose contents Claude Code loads at the start of every conversation, and the guide advises defining standard workflows in it for different types of tasks.

The guide's reasoning is that having Claude jump straight into code changes without planning creates rework. It names three ways this can go wrong: Claude might implement a solution that misses requirements, choose the wrong architectural approach, or make changes that break existing functionality. A written workflow tells Claude to think before acting, and it is already in context when each conversation begins.